**Q: If I have Claude run precedent transactions through the initiating-coverage skill, what kind of deals will it look for, and what ends up in the table?**

Under Task 3 of the initiating-coverage skill in anthropics/financial-services, Claude searches for 5-10 M&A deals. They should be in the same industry, date from the last 3-5 years, and be of similar size, defined as 0.5x to 2x the target's size. Announced and closed deals are both covered. The example table has columns for date, target, acquirer, deal value, LTM (last twelve months) EV/Revenue, LTM EV/EBITDA, premium and rationale, followed by a median row. Sample rationales include consolidation, platform and carve-out. This step is optional and applies only if M&A is relevant for the sector or company.